The logs of a warehouse inventory assistant look backwards to the engineer reading them. Two pieces of code, A and B, run around every Claude call. Their outgoing lines appear as A then B, yet their return lines appear as B then A.

That is the normal path through Anthropic SDK middleware, the hook that runs your code before the HTTP client sends a request and after it receives the response. With A registered ahead of B, one attempt goes like this:

1. The SDK, called by your code, passes the request to A.
2. A forwards it to B.
3. B forwards it to the HTTP client.
4. The response comes back from the HTTP client to B.
5. B returns it to A.
6. A returns it to the SDK.

This loop repeats for each attempt, including automatic retries. Your code receives the result from the SDK after the last attempt.